A small game studio uses Claude to draft character dialogue. The lead developer has three kinds of people to set up: a producer who only looks, writers' tooling that sends prompts, and herself as the person who oversees the account. She has started listing permissions by hand for each one.

Claude Models on Google Cloud (Anthropic managed) offers three predefined IAM roles that bundle the permissions for her:

- `roles/claude.viewer`, displayed as Claude Viewer
- `roles/claude.user`, displayed as Claude User
- `roles/claude.admin`, displayed as Claude Admin

The roles nest. Claude User contains all of Claude Viewer, and Claude Admin contains all of Claude User, so nobody needs two of them. The producer gets Viewer for `get` and `list` access, the tooling gets User to call `POST /v1/messages`, and she takes Admin. She grants each role on the Google Cloud project.